Glean connects company knowledge and workflows across systems. It is one of the productivity apps that Anthropic announced for Claude Marketplace, its catalog of partner agents and products, on November 4, 2026. Anthropic's description says that Glean helps employees find answers and complete multi-step tasks across connected apps.